# Decision Guide: The Questions Behind Gambit Robotics' Choice of Claude

Gambit Robotics, maker of an AI kitchen device that coaches home cooks, evaluated several AI models before picking Claude for its core product. Anthropic's case study names three deciding factors: reasoning, context and tone. It does not identify the Claude version or the other models tested. Gambit's criteria can be restated as questions.

**Can the model reason through ambiguity and remember the session?** Cooking brings partial camera views, occlusions (blocked views), heat changes and users who talk mid-action. Gambit needed a model that could work through these without hallucinating or over-correcting, while holding a whole cooking session in memory.

**Is reading text enough?** In Gambit's device, Claude uses optical character recognition (OCR) to read recipe text from photos, handwritten recipes included. Co-founder Nicole Maffeo ranked that skill second: "OCR matters, but reasoning and extended context matter more." For her, Claude's real differentiator is reasoning through complex, real-world situations while keeping long-running context and natural conversation.

**Does it obey the prompt without slowing down?** The case study reports that Claude followed 10–15% more prompt rules than the other models Gambit tested, with response times staying fast. The stated effects were fewer hallucinated steps, more consistent output and less manual correction.

**How does it sound to someone at the stove?** Maffeo said, "Claude's responses feel like a calm, competent sous-chef next to you, not a robotic checklist or a verbose explainer." She called that trust and clarity critical when AI is guiding people in a physical environment.